A bike-shop booking assistant always makes Claude either call a scheduling tool or answer in a fixed output shape. To speed up the first booking after opening, the developer duplicated a real request, asked for no output, and now sees `invalid_request_error` on every attempt.

Asking for no output means `max_tokens: 0`, the Claude API's way to pre-warm the prompt cache before traffic arrives. Such a request must not set `output_config.format`, and it must not set `tool_choice` to `{"type":"tool"}` or `{"type":"any"}`. Any one of them triggers the error.

Remove those fields from the pre-warm and put `cache_control` on the last block shared with real requests, the system prompt or tool definitions. Do not drop `output_config` wholesale: if bookings send an effort value such as `output_config={"effort": "high"}` (Python SDK), the pre-warm should send it too, since effort is rendered into the prompt.